**Getting outside events into a Claude Code session**

An event may originate in a messaging service or in a system you run yourself, and you may want a Claude Code session to receive it. For events from iMessage, Discord, Telegram, or your own webhooks, Claude Code has a dedicated way to push them into the session. That feature is called Channels, and it is the recommended choice for this need.